Scheduled deployments in self-hosted Claude Managed Agents follow the schedules stored in the backup after a restore, even if someone archived, paused, or edited them later. For backups taken on 0.20.0 or later, pause them all in the restored database before starting the server:

```sql
UPDATE deployments SET paused = TRUE, next_run_at = NULL
  WHERE archived_at IS NULL AND NOT paused RETURNING id;
```

Save the output, which lists the IDs that you paused.